**Q: Is it true that Anthropic's Code Modernization Playbook links software architecture to what a company is worth?**

Yes. In its discussion of financial impact, Anthropic's Code Modernization Playbook cites the Harvard Business Review as arguing that modern architectures increase company valuations. The mechanism in that argument is risk: modern architectures reduce technical risks, and lower technical risk raises the valuation. The argument belongs to the Harvard Business Review, and the playbook reports it in support of its own point that code modernization can translate to financial gains.